**Q: I've got contacts in vCard format and I'd like my assistant to manage its own address book. What does Inkbox offer for that?**

The Inkbox plugin lets an AI assistant maintain a contact book, and its Claude marketplace listing names nine contact tools. Two handle vCard: `inkbox_contacts_vcard_import` for import and `inkbox_contacts_vcard_export` for export. The other seven are:

- `inkbox_contact_create`
- `inkbox_contact_delete`
- `inkbox_contact_get`
- `inkbox_contact_lookup`
- `inkbox_contact_update`
- `inkbox_contact_rules_list`
- `inkbox_contacts_list`

The list and vCard tools for contacts use the plural prefix `inkbox_contacts_`, while the rest, including the rules tool, use the singular `inkbox_contact_`. Every action is scoped to the data of the Inkbox identity you chose when connecting.